Someone who already coordinates agents in Claude Code with a skill that fans out work, or with a directory of prompts for subagents, has material Claude can work from. Show Claude that orchestrator and request an equivalent workflow. What Claude writes is a script that a runtime executes in the background, holding the loop, the branching and the intermediate results itself, and it can be read and rerun. Claude Code calls this kind of script a dynamic workflow.